The launch-watcher agent in Anthropic's claude-for-legal product-legal plugin produces a digest of upcoming launches that may need legal review. To post that digest to Slack, the user's environment must have a Slack MCP (Model Context Protocol) server configured. When no Slack MCP server is available, the agent's instructions say to write the digest to a file instead, with `launch-radar-[date].md` given as an example name. The file explains that "the filtering logic is independent of the delivery path."